Two puzzles came up at a comic-lettering studio. Fonts that the agent downloaded during the morning job were missing in the afternoon job. And since the team edits the sandbox setup most weeks, nobody could say which settings had applied to an issue lettered in spring.

Both follow from how environments work in Claude Managed Agents (beta). An environment is a configuration that many sessions can reference by ID, yet every session receives its own sandbox instance, a fresh Linux container. No filesystem state passes between sessions, so the afternoon job never saw the morning's fonts.

The second puzzle exists because environments are not versioned. A team that updates one frequently has to keep its own record of the changes in order to match each session to the configuration it used. A dated change log in the studio's repository would do.